`ZoomMtgEmbedded.createClient()` is the entry point of Zoom Meeting SDK Web Component View. It returns a client instance, which renders embeddable meeting components inside a specific container element. The API is Promise-based and works with async/await, while events are handled with `on()` and `off()`. According to the Zoom plugin's Component View skill in Anthropic's knowledge-work-plugins repository, this view is best for custom layouts and for React, Vue or Angular apps.

```javascript
const client = ZoomMtgEmbedded.createClient();

client.on('event-name', callback);
client.off('event-name', callback);
```